After a long phone call, Devin came back to his desk and found that the soft background noise in his Claude Desktop app session had stopped. He wrote the theme himself as a Claude Code mod, and he began planning a timer in the mod to restart the noise.

The timer can't work, and he doesn't need one. A mod describes its sounds in the `sound` object it passes to `$.theme.set`, but the Desktop app decides when they play, at fixed moments. A mod has no way to trigger a theme sound.

The background part, `ambience`, plays while the session's window has focus. After 10 minutes without input it pauses, and the next input resumes it. Theme sound needs Claude Code v2.1.329 or later in the Code tab and has to be switched on with the speaker button. The terminal, the VS Code extension, and the mobile app play no theme sound.